Organizing video clips into collections is the subject of five tools, whose names cover creating a collection, listing collections, listing the clips in one, adding a clip, and exporting:

```
opusclip_create_collection
opusclip_list_collections
opusclip_list_clips_in_collection
opusclip_add_clip_to_collection
opusclip_export_collection
```

They are the collection tools of OpusClip, the Claude marketplace plugin that cuts long videos into short clips.